An LLM gateway that forwards traffic to Claude Platform on AWS may run apart from the process that owns the AWS credentials. Serverless functions can be in the same position, as can tools that accept bearer tokens but cannot sign with AWS Signature Version 4 (SigV4). If caller and credential holder were one process, SigV4 would usually be simpler, since being able to mint a token implies having SigV4 credentials. When they are separate, skip the long-lived key from the AWS Console and hand over a time-limited token made from AWS credentials, known as a short-term API key.